Measuring how long ago a plugin marketplace last tried to synchronize calls for the finish time of its latest attempt, which the Claude Enterprise Plugins API reports for failed attempts as well as successful ones. Two cases need care in the calculation. A connected repository still waiting for its first synchronization shows the marketplace's creation time, and a marketplace that is not synchronized shows `null`. The timestamp is on the `plugin_marketplace` object under the name `last_sync_ended_at`.